**Questions developers ask when their team adopts Claude Ship**

Claude Ship is a set of agents for GitHub pull requests on Team and Enterprise plans: Code Review, plus PR Steward and Claude Approvals, which are in public beta.

*Why are there new commits on my pull request, followed by another review?*
If PR Steward is on, it pushes its fixes as commits. It handles merge conflicts, failing checks, and review comments left by people or by review bots such as Code Review. A pushed fix can start a further review.

*Can I get a review and fixes locally?*
Yes. Run `/ship` in Claude Code on one of your own pull requests.

*I'm not an Owner. Can I manage the agents?*
On the Enterprise plan, an Owner can give you the **Claude Ship Admin** permission. It covers setting up and managing the three agents across all repositories and viewing their analytics. Adding usage credits and changing organization spend limits fall outside it.

*What does the Owner have to do?*
The Owner adds a role in **Organization settings > Roles**, sets **Claude Ship Admin** to **Can manage** under **Admin permissions**, and under **Capabilities** keeps on only the features you use in your own work. Next comes a group in **Groups** with that role and you in it. Finally, your role is set to **Custom** in **Members**, or in the identity provider if it manages roles.

*Do I keep my existing role?*
No. The change to **Custom** removes your built-in role, such as User or Admin.